**Background MCP tasks: where don't they work?**

The Claude changelog says that, for now, they don't work in some places, and it names three: project threads, incognito chats, and Claude Code's cloud scheduled tasks. It introduces these with the word "including," so they aren't presented as a complete list. A background MCP task is a long-running job that an MCP tool call starts through a connector that supports tasks, with Claude collecting the result when it's ready. The places where the changelog says such tasks do run are new chats in the unified Claude experience and Claude Code on the web.